A legal team tracing precedent through decades of case law and a healthcare provider reconciling clinical trial data with treatment protocols share a need: verifiable answers drawn from a large collection of documents. Anthropic's article of April 30, 2026 says that one division of labor fits both, with Claude doing the reasoning about the question and infrastructure guaranteeing the answer. That division is the architecture of Kepler, the startup behind Kepler Finance, and the article says it applies wherever professionals have this need.